**I'm new to plugins and just came across Code Simplifier. If there's one messy file I want tidied, can I point it there myself, and what would I even type?**

You can. Besides working proactively on code you have recently modified, the Code Simplifier agent accepts direct requests to review specific files or code sections. Its listing in the Claude plugin marketplace gives two sample prompts, both in ordinary language. One is "simplify this component" and the other is "refine the recently changed functions for clarity." The first targets a single component, while the second directs the agent to the functions you have just edited and names clarity as the goal.